# The shape of a message request in the Anthropic SDK for Go

Go programs reach the Claude API through the Anthropic SDK for Go, a library developed in the anthropics/anthropic-sdk-go repository. In this SDK a request is described by a struct, `anthropic.MessageNewParams`, and sent by a method, `client.Messages.New`. The method expects a context in the first position and the struct in the second.

The getting-started example for the SDK sets three fields on the struct: `MaxTokens`, `Messages` and `Model`.

```go
params := anthropic.MessageNewParams{
	MaxTokens: 1024,
	Messages: []anthropic.MessageParam{
		anthropic.NewUserMessage(anthropic.NewTextBlock("What is a quaternion?")),
	},
	Model: anthropic.ModelClaudeOpus5_6,
}
message, err := client.Messages.New(context.TODO(), params)
```

`Messages` is the field with the most structure, and it reads most easily from the inside out. At the center is the text itself, a Go string. `anthropic.NewTextBlock` turns the string into a text block. `anthropic.NewUserMessage` wraps that block into a message from the user. Finally, the user message becomes an element of a slice whose type is `[]anthropic.MessageParam`. Because the field is a slice of `anthropic.MessageParam`, even a lone question is written inside a slice literal.

`Model` names the model that should answer. The `anthropic` package offers constants for this purpose, and one of them can be assigned straight to the field. In the code above the constant is `anthropic.ModelClaudeOpus5_6`.

`MaxTokens` is set to a number, 1024 in this request.

The context stays outside the struct. `context.TODO()` comes from Go's standard `context` package and is passed directly as the first argument, ahead of `params`.